**Runbook review: EFS on Claude Models on Google Cloud (Google managed)**

A platform team drafted these operating notes for Enterprise Frontier Safeguards (EFS), the beta feature that keeps retained prompts and responses in the platform's Cloud Storage bucket. Each draft line is followed by the reviewer's comment.

> Draft: "To swap buckets, rename the module block in `main.tf` and apply."

The procedure adds a second module block and output with new names. Before that, the old bucket's open Safety Cases (reports of possible misuse from automated review) must be answered and closed. After rerunning the Terraform commands, configure notifications on the new bucket, sign in as an admin, and save it.

> Draft: "Key replacement: procedure unknown."

Create an additional key and save it the same way as the bucket.

> Draft: "Delete the old bucket and disable the old key once the new ones are saved."

Strike this. Data stored before the change still relies on them, and Anthropic needs both to keep working until they expire.

> Draft: "Our VPC Service Controls perimeter stays as is; raise it later if needed."

Raise it first. VPC Service Controls, like domain-restricted sharing, can stop setup, so contact the Anthropic account team ahead of time; the Google Cloud account team is another source of help. The perimeter must let the EFS service accounts through. Find them in the Terraform module's `cms-setup/accounts.tf`, or in the project-linking and key-access commands.

> Draft: "Run our internal Claude jobs in the EFS project too."

Move them elsewhere. On EFS-covered models, that project refuses requests with no active user profile, which affects both our own traffic and end customers without EFS.